# Decision Guide: Which Web Fetch Tool Version to Use

Claude's web fetch tool, which retrieves webpages and PDFs, comes in four versions. Dynamic filtering, listed below, is the feature in which Claude runs code to trim fetched content before it reaches the context window.

| Version | Capabilities |
|---|---|
| `web_fetch_20250910` | Basic fetch |
| `web_fetch_20260209` | Dynamic filtering only |
| `web_fetch_20260309` | Dynamic filtering and cache bypass |
| `web_fetch_20260318` (latest) | Supports dynamic filtering and adds response inclusion control for agentic workflows |

**Where does the application run?** Web fetch is stable, both with and without dynamic filtering, on the Claude API, Claude Platform on AWS, Claude Models on Google Cloud (Anthropic managed) and Microsoft Foundry. Foundry has a split. A deployment hosted on Azure must use `web_fetch_20250910`, and it gets no dynamic filtering, response inclusion or cache bypass. A Foundry deployment hosted on Anthropic can use any of the four.

**Which model is in use?** Dynamic filtering needs a Claude 4.6 or later model, or Claude Mythos Preview. For Claude Mythos Preview, web fetch is offered on the Claude API and Microsoft Foundry.

**Is the organization on Legacy ZDR or EFS ZDR?** The tool is eligible for Zero Data Retention (ZDR), with restrictions for Covered Models. However, `web_fetch_20260209` and every later version fall outside Legacy ZDR and EFS ZDR eligibility by default, because they use dynamic filtering. Setting `"allowed_callers": ["direct"]` on the tool disables that filtering.

**Does an agentic workflow need response inclusion control?** That control was added in `web_fetch_20260318`, so choose that version on a platform that supports it.